**Our help desk has a pile of old auto-assignment rules that half work. Ignore them when adding Claude routing?**

Study them first. A review of your current support process should establish which automated rules or workflows are already in place and in what cases they fail. It should also cover how edge cases and ambiguous tickets are handled now, so ask the agents what they do with a ticket that has no obvious home. This knowledge is directly useful for ticket routing with Claude: knowing more about how humans deal with particular cases makes you better able to work with Claude to do the job.